**How To: Prepare the Databricks CLI with the Databricks Plugin for Claude**

This walkthrough uses the two slash commands of the Databricks plugin for Claude to get CLI authentication in place before CLI-based work such as GPU training.

**1. Set up authentication.**

```
/setup
```

The command works in three stages. First comes an install check for the Databricks CLI. Next it sets up a profile of one of three types (OAuth, PAT or service principal), scoped either to a workspace or to the account level. Verification is the last stage.

**2. Check health.**

```
/doctor
```

This check is read-only. It examines the CLI and the profiles, and it tests whether authentication is valid using one API call. For a wider look, pass `full`:

```
/doctor full
```

The `full` form additionally checks compute and recent job failures.

**3. Move on to the CLI task.** For GPU training, the relevant skill is `databricks-ai-runtime`. It covers Databricks AI Runtime, meaning the `databricks air` CLI commands used for submitting and managing GPU training workloads on Databricks serverless compute.

**Hooks that run along the way.** The plugin also ships three hooks, each attached to an event. SessionStart runs when a session starts, UserPromptSubmit runs when a prompt is submitted, and PostToolUse runs after a tool call.